Duplicates never appear for a limiter that both the organization and a Claude workspace have values for: the workspace's stored override takes the single slot. A group where the workspace overrides `input_tokens_per_minute` at 500000 and inherits `output_tokens_per_minute` at 800000 shows both, once each, in the same entry. A type that only the workspace overrides is listed as well. This merged `limits[]` comes from the Rate Limits API (Admin API) endpoint `/v1/organizations/workspaces/{workspace_id}/rate_limits` called with `include_inherited=true`.